Kwame, a researcher who reads long replies all day, wants serif type and blue bubbles for his own messages in the Claude Desktop app's Code tab, and he wants to see an explanation if a value is wrong.

He writes a Claude Code mod, a plugin whose JavaScript applies a message `style` in a `session.start` hook, which runs when a session starts:

```javascript
const style = {
  Text: { fontFamily: ['serif'], fontSize: 15, lineHeight: 22 },
  UserMessage: { backgroundColor: '#1d5fd1', color: '#ffffff', radius: [18, 18, 4, 18], padding: 12 },
}

export function register(on) {
  on('session.start', async ($, e, next) => {
    try {
      await $.theme.set({ style })
    } catch (error) {
      $.ui.log(error.message)
    }
    return next(e)
  })
}
```

If `$.theme.set` rejects the style, the `catch` block writes the error to the transcript. This needs Claude Code v2.1.329 or later in the Code tab. The terminal, VS Code extension, and mobile app show messages unstyled.